Empty `stdout` together with `return_code` 0 can accompany a tool call that never got its answer. Consider programmatic tool calling on the Claude API, in which Claude's code calls tools using `code_execution_20260120` or later, and a `query_database` result that fails to arrive within about 4 minutes. In the example response for this case, the `code_execution_tool_result` block holds an ordinary `code_execution_result`. The single trace of the failure is the line `TimeoutError: Calling tool ['query_database'] timed out (no response after 270s).`, which is in the `stderr` field.